**Q: I maintain an MCP server that kicks off CI pipelines. How do clients find out that it can return tasks?**

Your server advertises the MCP Tasks extension in the capabilities that it returns from `server/discover`. Put the identifier `io.modelcontextprotocol/tasks` under `capabilities.extensions`, with an empty object as the value:

```jsonc
{
  "jsonrpc": "2.0",
  "id": 1,
  "result": {
    // Other fields...
    "capabilities": {
      "extensions": {
        "io.modelcontextprotocol/tasks": {},
      },
    },
  },
}
```

Advertising covers only the server's half of the opt-in. The client declares the same extension in its per-request capabilities, and your server has to verify that declaration before it returns a `CreateTaskResult`, the task handle sent in place of a final result.